**`~~data warehouse` in the Data Analyst plugin**

`~~data warehouse` is the placeholder that the Data Analyst plugin, from the anthropics/knowledge-work-plugins GitHub repository, uses for whichever data warehouse the user connects. The plugin lists four included MCP servers for this category: Snowflake, Databricks, BigQuery and Definite. Three of them carry a caveat. The Snowflake, Databricks and Definite entries are marked "Placeholder — MCP URL not yet configured," while BigQuery has no such mark. Redshift, PostgreSQL and MySQL appear as other options for the category.